**Invoking `/privacy-legal:use-case-triage`**

`/privacy-legal:use-case-triage` runs the triage skill of the Privacy Counsel plugin in Anthropic's anthropics/claude-for-legal repository. The command takes a description of the data processing activity or feature as its argument:

```
/privacy-legal:use-case-triage "New feature that uses behavioral data to personalize content recommendations"
```

The skill is meant for requests such as "does this need a PIA" (a privacy impact assessment), "triage this feature", "privacy check on X" or "is this okay from a privacy perspective". It also applies when a user describes a new data processing activity, product feature or vendor relationship.